**"Consent required" Vertex keys in Claude Desktop on 3P**

"Consent required" is a label on several configuration keys for Claude Desktop on 3P with Google Cloud's Agent Platform (formerly Vertex AI), including `inferenceVertexBaseUrl`, `inferenceVertexOAuthClientId`, `inferenceVertexWorkforceAudience`, `inferenceVertexWorkforceUserProject` and `inferenceVertexWorkforceOidc`. When a bootstrap server (a server that delivers configuration to the app) supplies one of these values, it applies only after the user approves it. The exception is a server whose address was set by machine-scoped device management. The `trustBootstrapDelivery` key overrides this default. Values from an MDM profile, the local configuration file or the Enterprise Admin Console need no approval.